**Wording the request to merge duplicate names**

A procurement analyst wants supplier names from many contracts collapsed into one entry per vendor. Her first instruction, "merge the duplicates", says nothing about vendors with no duplicate or about which spelling to keep.

The entity resolution prompt in the Claude Cookbook knowledge graph guide, sent to `claude-sonnet-5-5`, spells those rules out. Entities go inside `<entities>` tags as `- name: description` lines:

```python
RESOLVE_PROMPT = """Below are {entity_type} entities extracted from several documents. Some are different surface forms of the same real-world entity.
<entities>
{entity_list}
</entities>
Cluster them. Each input name must appear in exactly one cluster's aliases list. Entities that are genuinely distinct get their own single-element cluster. Use the descriptions to avoid merging entities that merely share a name. The canonical name should be the most complete, unambiguous form."""
```

Every name is to land in one cluster only, a vendor with no variants is to stand alone, and the fullest unambiguous name becomes canonical. She should still check that no name was omitted.